**`add_results`: append or merge (Claude Messages API, async tools)**

`add_results` is the Python helper in Anthropic's async tool loop tutorial that decides where tool results are stored. After Claude has responded to the previous results, it opens a fresh `user` message. When Claude's response is missing from the history, it reuses the previous results message, and a newer result for a call overwrites the older one. The dict `last_results`, keyed by `tool_use_id` and cleared whenever a response is stored, tells the two cases apart:

```python
def add_results(results: list[ToolResultBlockParam]) -> None:
    if last_results:
        messages.pop()
    for result in results:
        last_results[result["tool_use_id"]] = result
    messages.append({"role": "user", "content": list(last_results.values())})
```